**On-call runbook: slow, throttled or truncated JSON responses**

Use this runbook for a service that calls Claude Opus 5.6 or Claude Sonnet 5.6 through the Claude API with a JSON output schema in `output_config.format`.

**Alert: latency rose right after a deploy.** Check whether the deploy changed the schema. A schema that is new to the API has to be compiled, and the first request pays for that once. Requests that reuse it draw on a 24-hour cache.

**Alert: 429 or 529 errors with an unchanged schema.** The cache is no guarantee on these two models. Claude Opus 5.6 and Claude Sonnet 5.6 can compile an identical JSON output schema again on a later request, and compiling often can return either status code.

**Alert: streams are dropped as idle.** Compare the client's idle timeout with the stream's rhythm. Structured outputs arrive in larger pieces, and pings can be 30 seconds apart during a long pause. Give the timeout room beyond that gap.

**Alert: the parser rejects the JSON.** Look up the `stop_reason` of the failing responses, and confirm that the code reads it before parsing.

- `"max_tokens"` means the output may be incomplete. Raise the limit to about twice the output you expect, since output that is never returned can still count toward it.
- `"refusal"` means Claude declined for safety reasons, and the output may not follow the schema.
- `"schema_enforcement_failed"` means the output never matched the schema, and the response must be discarded.

**Alert: fewer tool calls than expected.** A successful response can contain fewer calls than Claude made, so a low count alone does not mark a failed request.